**Needing more than 600 Compliance API requests per minute**

Going faster than 600 requests a minute against `/v1/compliance/*` takes a conversation with your Anthropic representative, who is the contact for a higher limit. A team cannot get there by rotating through several keys or dividing work among endpoints. Every Compliance Access Key under a parent organization, each Admin API key of its linked organizations, and all the endpoints are counted together. This pooled count is the Claude Compliance API's shared rate limit, set per parent organization.